# Worked example: a Bash command reports back from inside a container

A developer runs Claude Code as process ID 1 in a container, in a session that bypasses permission prompts, with no `crossSessionInbound` value set. A Bash command runs a slow build and posts the result to the session's own inbox socket, the endpoint that cross-session messaging uses for local delivery.

**First attempt: nothing arrives.** The script connected before starting the build. Claude Code closes any connection that goes 30 seconds without a complete line. The fix is to capture the build output first and connect once the message is ready.

**Second attempt: the message is held for approval.** Socket messages face the usual inbound controls, with an exception for own-child messages: when no `crossSessionInbound` value applies, Claude Code delivers a message verified as coming from the session's own child, such as a hook or Bash command. Here verification failed. On Linux, including WSL 2, process evidence normally works even after the child exits, but a container with Claude Code as process ID 1 offers none. Unverified messages assert no permission class, so a bypassing session holds them.

**Third attempt: delivered.** The script opens with the auth line, filling in `CLAUDE_CODE_MESSAGING_TOKEN`:

```json
{"type":"auth","token":"<token>"}
```

Claude Code verifies the child by token where process evidence is missing. The same fallback serves macOS once the posting process has exited, and it is the only method on native Windows.

Had the session been sandboxed, `sandbox.network.allowAllUnixSockets` and `sandbox.network.allowUnixSockets` would control whether the command could reach the socket at all.